A dataset that had been written off became a new research direction within a single afternoon, one customer reported, after an AI review of a clinical research project for Rakuten Medical. Three other frontier models had approved the project. The reviewing model spotted a gap they had all missed, pushed for further testing of it, and proposed an entirely new hypothesis. The testimonial, published on the Claude Platform page, credits this to Claude Fable 5.1.